A support engineer named Adaeze has a Windows meeting bot that can join Zoom calls, but it never notices when a customer types a question. She needs the app to be told whenever something happens in the conversation.

The Windows Meeting SDK chat example in the partner-built Zoom plugin, part of Anthropic's knowledge-work-plugins repository, handles this with a listener object. Its class `MeetingChatEventListener` implements the SDK interface `IMeetingChatCtrlEvent`, whose callbacks include `onChatMsgNotification` for newly arrived messages. The app creates an instance and registers it with `SetEvent` on `g_chatController`, the `IMeetingChatController` obtained earlier. Because `SetEvent` returns an `SDKError`, the example compares the result with `SDKERR_SUCCESS` and, on any other value, logs the error and returns.

```cpp
g_chatListener = new MeetingChatEventListener();
SDKError err = g_chatController->SetEvent(g_chatListener);
if (err != SDKERR_SUCCESS) {
    std::cerr << "Failed to set chat event listener: " << err << std::endl;
    return;
}
```